The worker-classification skill in Anthropic's employment-legal plugin (claude-for-legal repository) begins by telling Claude to load a configuration file and take two things from it: the jurisdictional footprint and the escalation table. The file's path is:

```
~/.claude/plugins/config/claude-for-legal/employment-legal/CLAUDE.md
```

If the attorney supplies details upfront, the skill instructs Claude to extract what is available and ask only about the gaps, without re-asking for information already provided.